Whether an incoming demand letter becomes a new matter in the litigation portfolio is the user's decision in Anthropic's litigation-legal plugin, which is published in the claude-for-legal repository. The triage offers a recommendation on the point and goes no further on its own. Making the matter-creation call is listed among the things that the plugin's inbound triage skill, `demand-received`, does not do.